Duplicating a role in Zoom Contact Center, assigning or unassigning it, deleting its privileges, and creating, updating or deleting the role itself are all changes grouped under one classic OAuth scope. The Zoom plugin's `classic-scopes.md` reference in the anthropics/knowledge-work-plugins repository names that scope `contact_center_role:write:admin`. Lookups are listed separately: fetching a role, listing roles and listing the users of a role are associated with `contact_center_role:read:admin`.